# Briefing: Who Does What When Connecting a Plant System

**Subject:** the split between skill and person in the custom-connector skill of Anthropic's Claude for Manufacturing plugin.

**The boundary.** A Claude skill produces artifacts; it does not stand up or host infrastructure. The plugin's access-ladder reference, which ranks seven ways to reach a system, puts the pattern this way: "the skill removes the thinking, the research and the writing; a person performs the privileged action." It describes this as the same approval boundary the rest of the plugin runs on, and as what makes a connector skill safe to ship.

**The split at each tier** (MCP means a Model Context Protocol server; DBA means database administrator):

- **Tier 1, vendor MCP.** The skill supplies a research finding, plan-tier check, step-by-step setup instructions, scope recommendation and a test call once connected. The customer's admin generates credentials and enables the connector.
- **Tier 2, community MCP.** The skill evaluates currency, maintainer, requested scope and security review, then gives a recommendation and setup instructions. The customer or an engineer installs it.
- **Tier 3, API wrapper.** The skill writes the API assessment, scoped surface design, wrapper code, field mapping and deployment instructions. An engineer reviews, deploys and hosts it.
- **Tier 4, database view.** The skill drafts the view definition or SQL, field mapping and access request. The customer's DBA creates the view and grants read access.
- **Tier 5, Zapier bridge.** The skill specifies the Zap (trigger, filter, action, field mapping, destination) and estimates cost at the customer's volume. The customer builds it in Zapier's UI.
- **Tier 6, screen-level automation (RPA).** The skill recommends against it with specific reasons. A person preferably does nothing.
- **Tier 7, export contract.** The skill specifies fields, types, format, cadence, naming and landing path. The customer's IT builds the scheduled export.